**Glossary: five terms in Claude tool use**

These terms come up when an application lets Claude call functions that a developer wrote on Claude Platform.

**Tool definition.** The description of a tool that Claude works from. Defining tools has three parts: specifying the schema, writing an effective description, and controlling when Claude calls the tool.

**Strict tool use.** The feature that enforces JSON Schema compliance on the inputs Claude supplies to a tool. It is the one to pick when those inputs have to match the schema.

**`tool_use` and `tool_result`.** The two halves of handling a tool call. The application parses the `tool_use` block to read Claude's call, and it formats a `tool_result` response to send the outcome back.

**`is_error`.** The means of handling errors when processing Claude's tool calls.

**Parallel tool use.** The feature that covers parallel tool calls. A developer can enable such calls, format them and disable them.

The terms fall into a rough order of work. A definition comes first, and strict tool use constrains the inputs that Claude produces against a schema. The `tool_use`, `tool_result` and `is_error` trio describes what happens once a call arrives. Parallel tool use matters when calls are made in parallel.

A related helper is the SDK tool runner, which is in beta. It automates tool calls, tool results and conversation management, and it wraps errors. An application that needs human-in-the-loop approval, custom logging or conditional execution uses the manual loop instead, where the developer's own code handles the tool calls and results.